With limited meeting time, an administrator at a construction company can't give every Claude Enterprise rollout question the same depth. He has been guessing which ones will be hard.

The intake questionnaire in Claude Academy's course on deploying Claude Enterprise replaces the guess. It is an interactive widget in the lesson on owners and intake, and it asks about four things: the company's shape, its directory, its regulated work and the administrator's mandate. It then flags which of the five decisions (Structure & Identity, Access, Governance, Spend, Visibility) need extra attention at that company and gives the reason for each flag.

The decisions appear in the order in which they have to be made. He runs the intake after naming an owner for each decision and before making any of them, and he can copy the result into the course's work-along companion.